# Archive or delete? Retiring an environment on the Claude platform

The beta Environments API of the Claude platform has two separate operations for an environment that is no longer wanted for new work. Both identify the environment by its ID.

| | Archive | Delete |
|---|---|---|
| Method | `POST` | `DELETE` |
| Path | `/v1/environments/{environment_id}/archive` | `/v1/environments/{environment_id}` |
| Documented result | The environment cannot be used to create new sessions | The environment is deleted and a confirmation of the deletion is returned |

**Archiving** fits the goal of stopping new sessions from being created with an environment. It has a second consequence to plan for: an archived environment cannot be updated. The API reports that situation with HTTP status 400 and the error code `environment_archived`. Any configuration change that is still needed should therefore be made before the archive call.

**Deleting** fits the goal of removing the environment. The request uses the environment's plain path with no suffix, and the API answers by confirming the deletion.

As an example, a team finishes with an environment and sends `POST /v1/environments/{environment_id}/archive`. From then on, new sessions cannot be created with it. A teammate who later tries to update its configuration receives `environment_archived` with status 400. Had the team sent `DELETE /v1/environments/{environment_id}` at the start, the reply to that call would have been the deletion confirmation.